# One-off recap or daily rollup: choosing a Claude Tag catch-up

Claude Tag, which summarizes Slack threads and channels when asked, offers catch-up in more than one form. You can get a recap once, schedule a morning rollup of open threads, and see what is waiting on you. Whichever form you pick, the output is a summary of what was said in Slack. The prompt determines whether that summary arrives a single time or each morning.

**Choose a one-off recap when the gap is an event.** A thread grew to forty replies while you slept, or you stayed out of a channel for a week. One message to `@Claude` closes that gap, and the summary comes back once.

**Choose a daily rollup when the gap is a habit.** If the first part of every morning goes to re-reading channels, schedule the recap instead of asking for it by hand. A single Slack message sets up a rollup that posts before your day begins.

| Situation | Better fit |
|---|---|
| Forty overnight replies in one thread | One-off recap |
| A week away from a channel | One-off recap |
| Re-reading channels every morning | Scheduled daily rollup |

Scheduling does not lock you in. A daily recap counts as standing work, meaning scheduled work that Claude Tag keeps running, and standing work can be listed or canceled later.